**Q: When the historian, MES, ERP and maintenance log disagree on when something happened, one of them has to be wrong, doesn't it?**

No, at least not in the view of the `root-cause-capa` skill in the Claude for Manufacturing plugin. Its time-alignment reference says none of the four is wrong, because they are answering different questions. The ERP posts at transaction time, for example, while the maintenance system shows when a technician made the entry.

The danger comes from laying those timestamps on one timeline without reconciling them. In the reference's illustration, a bearing that failed at 14:10 sits next to a tolerance excursion at 18:10, and the four-hour gap disappears into a confident sentence about causation.